A US Letter page is 612×792 points when a point equals 1/72 inch, and that is the unit used to position markup in the pdf-viewer plugin from anthropics/knowledge-work-plugins. Measurement starts at the top-left, so a larger Y value lies lower on the page. Besides any coordinates, each annotation carries a unique string `id`, a `type` and a `page` number counted from 1. These rules come from the plugin's view-pdf skill.